"What's the least I need from you?" asks the app developer at a furniture-repair marketplace. The infrastructure engineer manages the quote-drafting agent in Terraform and has been sending over long dumps of attributes, and nobody is sure which ones matter for getting the agent going.

Two values are required. A Managed Agents session on Claude Platform needs the agent's `id` and the `environment_id`. The Anthropic Terraform provider (`anthropics/anthropic`) doesn't treat sessions as resources, so an apply won't start one. The engineer outputs those two values from the Terraform configuration, and the app developer uses them in the request passed to the SDK's method for creating a session.

The other values that a session can name are optional: the agent's `version`, the `vault_ids`, and memory stores mounted as `resources`. If the quote-drafting flow uses none of them, the two required outputs are enough.